To diagnose a failed EDR (endpoint detection and response) sensor install in Claude's virtual machine, read three things on the record from Claude Desktop. The user attribution identity is on every EDR install record. How the run ended, one of `switched_off`, `refused_host`, `refused_guest`, `script_failed` or `unknown`, is in `edr_outcome_kind`. The cause within that kind is in `edr_outcome_reason`, which is left out when Anthropic has switched the integration off for all vendors. New reasons can appear as the app changes, and an unfamiliar one should count as a failure.